**The authorization `code`: one use, 5 minutes**

`code` is the query parameter that `auth.claude.com` adds to the callback after a user approves an app in Sign in with Claude (beta). It works once, and it expires after 5 minutes. Its purpose is to be traded at the token endpoint for an ID token, the signed JWT that describes the user. As soon as the checks on `state`, `iss` and `error` pass, your back end should make that exchange without delay.